**Is it possible to talk out loud to Claude Code instead of typing, and does my plan include that?**

Yes, Claude Code on web and desktop supports voice conversations with Claude. To begin one, open a session and select Talk to Claude. The feature is in beta, and the plans that have it are Pro, Max, Ultra, and Team. A subscriber on any of those four plans can start a spoken conversation from a Claude Code session on the web or on desktop, keeping in mind that the feature carries a beta label.